MagicSchool moved to an Anthropic enterprise account after surveying its engineers. Chris Rohlfs, Staff Data Scientist for AI Trust, Safety, and Quality at the K-12 company, mentioned the upgrade while discussing the team's adoption of Claude Code. He framed developer preference as a meaningful signal: "One important measure of impact is, when you give developers a choice, what do they use?" Leadership made the upgrade decision based on the engineering team's survey results, according to Rohlfs.